An architecture firm renders floor plans on its own GPU machines, so its Managed Agents assistant uses a self-hosted sandbox, where the firm's environment runs the tools. To see how long each render tool takes, an engineer has been logging in to the machines and reading process output.

In this arrangement the tool spans come from the Anthropic SDK instead of the API. The environment worker in the Python, TypeScript, and Go SDKs traces the tools that it runs with OpenTelemetry, emitting a span per tool and per request that it sends. Each work item gets one `anthropic.environment.work` span that groups them.

Two steps are required. The engineer sets up SDK tracing in the process that runs the worker, then allows network traffic from the sandbox to the firm's observability platform or OpenTelemetry Collector. When the worker sends a tool result, that request's API span nests under its SDK span.